Before designing a batch job around very long responses, a developer should confirm the model qualifies for 300k output tokens. In the Haiku family the qualifying model is Claude Haiku 5.5. For Sonnet, the versions are Claude Sonnet 4.6, 5, and 5.5. Five Opus versions qualify: Claude Opus 4.6, 4.7, 4.8, 5, and 5.5. Each reaches the higher limit on the Message Batches API through a beta header named `output-300k-2026-03-24`.